**`client.beta.organization.ip_allowlist` (Anthropic Python SDK, beta)**

The `ip_allowlist` resource under `client.beta.organization` gives the Anthropic Python SDK access to an organization's IP allowlist. Its `retrieve()` method accepts no arguments and issues GET /v1/organizations/ip_allowlist, while `update(**params)` issues POST /v1/organizations/ip_allowlist to change the allowlist. The return type is `BetaIPAllowlist` in both cases, and both methods belong to the SDK's beta namespace.

```python
allowlist = client.beta.organization.ip_allowlist.retrieve()
allowlist = client.beta.organization.ip_allowlist.update(**params)
```